**Resource usage and use cases of Zoom bot types**

A Meeting SDK bot, which joins a Zoom meeting as a visible participant, has higher resource usage because it runs the full SDK, according to the Zoom plugin's Meeting SDK Bot (Linux) guide. The guide lists interactive bots, recording and moderation as its use cases. An RTMS bot, which operates as an invisible read-only service, has lower usage since it is WebSocket only, and it suits passive transcription and analytics.